Can you give me a mental model for how ERP rules are organized in Tres Finance?

The tres-erp-rule-suggestions skill in the TRES Finance plugin for Claude Code treats the rules as five layers. The default layer (`type: "DEFAULT"`) is the catch-all fallback for all account fields, and there is only one per integration. The inventory layer holds per-asset or per-wallet rules that set `inventory_account`. The behavioral layer consists of tag rules that set income or expense accounts based on transaction type. The fee/gain-loss layer sets fee, gain and loss accounts. The override layer contains narrow rules for specific combinations and edge cases.